**The manual tool-use loop in the Claude TypeScript SDK**

A manual tool-use loop is a `while (true)` around `client.messages.create`. When `stop_reason` is anything other than `"tool_use"`, it prints the `text` blocks as the final answer and breaks. Otherwise it records Claude's turn, answers each `tool_use` block (a requested call) with a `tool_result`, and repeats. `client` is the SDK client, `tools` your definitions, and `runTool` your function that executes a tool.

```typescript
while (true) {
  const response = await client.messages.create({
    model: "claude-sonnet-5",
    max_tokens: 1024,
    messages,
    tools,
  });

  if (response.stop_reason !== "tool_use") {
    for (const block of response.content) {
      if (block.type === "text") console.log(block.text);
    }
    break;
  }

  messages.push({ role: "assistant", content: response.content });

  const toolResults = response.content
    .filter((block) => block.type === "tool_use")
    .map((block) => ({
      type: "tool_result",
      tool_use_id: block.id,
      content: runTool(block.name, block.input),
    }));

  messages.push({ role: "user", content: toolResults });
}
```